# Worked example: completing an unfinished purge in Claude Code

Dana has finished with a repository at `~/work/my-repo` and wants Claude Code to drop the transcripts, auto memory and other local state it holds for that project. She runs `claude purge` with no arguments, selects the project from the interactive list, and confirms the plan. The run reports `Couldn't delete` for several items. Her installed Claude Code at that moment is older than v2.1.339.

**Handling the listed items.** Dana does not retry straight away. Each listed item needs attention first, so she follows the instructions where Claude Code printed some and fixes the cause for the others.

**Retrying.** The retry is the same command, with one adjustment. Because she chose the project from the list the first time, she now supplies its path:

```bash
claude purge ~/work/my-repo
```

**Checking the version.** Dana upgraded Claude Code to a version after v2.1.339 between the two runs. That does not change her situation, because the version that counts is the one that ran the failed purge. Hers was earlier than v2.1.339, so the retry is only part of the work.

**Cleaning up by hand.** She returns to the `Couldn't delete` list from the failed run and looks for paths inside these four directories:

- `~/.claude/projects/`
- `~/.claude/tasks/`
- `~/.claude/debug/`
- `~/.claude/file-history/`

Suppose the list includes `~/.claude/projects/-home-user-work-my-repo`. That path is inside the first directory, so Dana deletes it manually. She removes only the listed paths and leaves the four parent directories in place. Listed items located anywhere else are outside this manual step; for those, the fix and the retry are the procedure.